Spending $40 one week and $150 the next gets a Claude Enterprise member flagged under a rule that uses a multiple of three. An admin can respond by contacting the member or by changing their cap through `POST /v1/organizations/spend_limits` in the Spend Limits API. Treat the newest numbers with care, because recent cost may yet change and the final day may be incomplete. Moving `starting_at` and `ending_at` back by 1 day drops that final day. The two 7-day sums are built from Usage and Cost Analytics API daily cost rows grouped by `group.actor.user_id`.